A pre-authenticated URL, meaning a link that already carries access to a protected resource, is forbidden in Model Context Protocol (MCP) elicitation. Under the 2026-07-28 specification, a server that sends a URL mode elicitation request, which directs the user to an external URL through the client, MUST NOT provide a URL that is pre-authenticated to access a protected resource. The reason is impersonation: a malicious client could use such a URL to act as the user.